# Code review: a threshold compaction request with three problems

A pull request adds automatic summarization to a Python agent that calls the Messages API on the Claude API. The feature is threshold compaction (beta), which condenses older context when input tokens reach a trigger. The author plans to add `tools` next and to "summarize with a cheaper model later."

```python
import anthropic

client = anthropic.Anthropic()

response = client.beta.messages.create(
    betas=["compact-2026-01-12"],
    model="claude-haiku-4-5-20251001",
    max_tokens=16000,
    messages=[{"role": "user", "content": "Help me build a website"}],
    context_management={
        "edits": [
            {
                "type": "compact_20260112",
                "trigger": {"type": "input_tokens", "value": 30000},
            }
        ]
    },
)
```

**Comment 1: the trigger is too low.** A value of 30,000 is under the minimum of 50,000 input tokens. Raise it, for example to `100000`, or remove `trigger` and accept the default of 150,000.

**Comment 2: the model is not listed for this API.** Claude Haiku 4.5 gets compaction through Managed Agents, but it isn't on the Messages API list. On the Claude API, that list covers Claude Haiku 5.5; Claude Sonnet 5.6, 5.5, 5 and 4.6; Claude Opus 5.6, 5.5, 5, 4.8, 4.7 and 4.6; Claude Fable 5.2, 5.1 and 5; and Claude Mythos 5.2, 5.1, 5 and Mythos Preview. Switching to `claude-haiku-5-5` stays within the Haiku family.

**Comment 3: the cheaper-summarizer plan can't be built with this feature.** Whatever `model` the request names is the model that produces the summary. Threshold compaction has no setting for a second model.

**Note for the tools follow-up.** With `tools` in the request, the model sometimes calls a tool when it should be summarizing, and the `compaction` block then has `content: null`. The follow-up needs to handle that case.